`quality_clause_acceptance` is a required enum on the claude-for-manufacturing plugin's supplier bid record, with the values `accepted_all`, `accepted_with_exceptions` and `not_stated`. The value `not_stated` is never read as accepted. `clause_exceptions` lists each clause the supplier excepted, in the supplier's words, and is empty only under `accepted_all`. A separate list, `exceptions`, holds every other exclusion or assumption the supplier listed, verbatim; an empty list there means they listed none.